**Where do I tell Anthropic that my Claude connector supports auto-connect?**

Use the developer portal at https://claude.ai/directory/manage. Auto-connect is Enterprise Managed Auth, available on Team and Enterprise plans, and only Verified listings get marked as supporting it.

1. Open your listing and click **Declare support** on the **Auto-connect** card.
2. Select **My server accepts ID-JAG tokens (jwt-bearer grant)**. ID-JAG is the Identity Assertion JWT Authorization Grant, and this selection checks your server's metadata.
3. Under **Identity sources your server accepts**, pick **IdP-managed**, **Claude-issued**, or both.
4. If you picked **Claude-issued** and use tenant IDs, set **Tenant ID field in Claude-issued setup**.
5. Put your setup documentation's URL in **Setup guide for admins**, and save.

Anthropic may review the declaration before marking the listing.